`instructions` is an optional body parameter of the beta Claude Tag Create Bundle request, `POST /v1/organizations/claude_tag/bundles`. It holds instructions for Claude, up to 10,000 bytes (UTF-8), and these are added to the instructions of every session that can use the Bundle. A Bundle is a named set of access that Claude can use in a Slack channel or workspace. If the value is null or empty, the Bundle has no instructions.